Kenji, an IT administrator at a design agency, has a spreadsheet of identifiers copied from various Claude Tag responses. Some begin with `capp_` and some with `btgt_`, and he cannot remember which one belongs in the first slot of the URL when he unlinks a Bundle from Slack.

For Detach Bundle, the beta Claude API organization endpoint that detaches a Bundle from a Slack channel or Slack workspace, the first path parameter is `bundle_id`. It is a string holding the Bundle's identifier, and that identifier starts with `capp_`:

```
DELETE /v1/organizations/claude_tag/bundles/{bundle_id}/targets/{target_id}
```

So the `capp_` value goes directly after `bundles/`. The `btgt_` value identifies the Bundle Target, the attachment itself, and goes after `targets/`. Kenji can sort his spreadsheet into two columns by prefix before building the requests.